**Q: A skill I migrated from the Claude Science app showed up disabled in Claude, and after I enabled another one, a step failed. What's going on?**

These are two separate behaviors. Specialists and skills land in Claude turned off when they were off in the standalone Claude Science app, or when they had restrictions there that can't carry over. Switch them on under Plugins or Customize; your sidebar shows one or the other.

The failing step probably depends on a tool that existed only in the app, such as its environment manager. Specialists and custom skills keep their instructions when they move, but steps built on app-only tools may not run in Claude. When that happens, ask Claude to find another way to do the step.